After each small commit, a pottery studio's developer replays all her saved kiln-scheduling chats against Claude Opus 5.5, hoping to watch lost reasoning shrink. It stays flat for three commits running.

The replay is being used too early. In a preserved-thinking migration on the Claude API, where edits to already-sent content invalidate later `thinking` blocks, the probe is the end-to-end re-measure. Individual fixes are judged with `prefix_diff.py` on the first-break pair, the two requests where a conversation first broke. Each line it prints, called an attribution line, is one edit. Only when the whole set of lines on that pair is gone does the probe run again.

She then uses the same slice of conversations as before and compares two results with the previous kept state: the share of conversations that have a break, and the turn at which the first break occurs.